**Timebase Atlas on the Claude Marketplace**

Timebase Atlas is a plugin listed on the Claude marketplace at claude.com/marketplace/plugins/timebase-atlas. Its listing calls Timebase Atlas "the knowledge model for industrial data" and describes it as a knowledge graph. According to that description, the graph takes tags, rows and topics from across a plant and turns them into a model that both people and agents can reason over.

The contents of the plugin fall into three parts. The first is a single component named Atlas, which the listing labels "Sends data to another service."

The second part is a group of eight task components, each named for the job that it does:

- bind-historian-tags
- build-domain
- build-library
- calculate-properties
- connect
- explain-model
- map-instances
- query-atlas

A separate group of four makes up the third part: architect, builder, domain-analyst and reviewer.

Among the eight task components, connect is the one concerned with access rather than with the model itself. It connects Claude Code to a Timebase Atlas MCP server, and it also fixes a connection that is not working. The listing says to use it when a user wants to add Atlas, set it up or sign in to it from Claude Code. The other seven work on Atlas domains and libraries: building them, filling them with instances, binding or calculating their properties, explaining them and querying them.